If scheduled agent runs must stop on Claude Models on Google Cloud (Anthropic managed), removing Google Cloud access will not achieve it, because the Claude Managed Agents (beta) schedule stays active after a revocation. Act on the deployment itself. To block new scheduled runs while still permitting manual ones, pause it. For a permanent end to the schedule, archive the deployment. Neither action ends a session in progress.